Leading indicators, as defined by the write-spec skill in Anthropic's product-management plugin, are success metrics that change quickly after launch, within days to weeks. The skill lists six. Adoption rate is the percentage of eligible users who try the feature, and activation rate is the percentage who complete the core action. Task completion rate is the percentage who accomplish their goal. Time to complete measures how long the core workflow takes, error rate tracks how often users hit errors or dead ends, and feature usage frequency shows how often they return.